# Review Checklist for an anthropic_telemetry_destination Block

This checklist covers the validation rules of `anthropic_telemetry_destination`, the Anthropic Terraform provider's resource for an OpenTelemetry destination.

**Arguments**

- Are both required arguments, `endpoint_url` and `workspaces`, present? The documented example contains exactly these, with a placeholder URL:

```terraform
resource "anthropic_telemetry_destination" "example_telemetry_destination" {
  endpoint_url = "https://gateway.example.com"
  workspaces   = { all = {} }
}
```

- The optional arguments are `display_name`, `headers_wo`, `headers_wo_version` and `traces`. If `display_name`, the human-readable name, is set, does it have 1 to 255 characters?

**Endpoint**

`endpoint_url` is the base URL of the collector's OTLP/HTTP endpoint.

- Does it use `https` with a hostname rather than an IP address?
- If it names a port, is that port 443?
- Is it free of a query string, a fragment, and a username and password?
- Is it 2,048 characters or shorter?

**Header sizes**

`headers_wo` holds the request headers sent with each delivery.

- Are there 20 headers or fewer?
- Is each name within 128 characters, and do all names differ in more than case?
- Is each value printable ASCII, within 4,096 characters, and without a leading or trailing space?
- Do names and values together fit within 16,384 bytes?

**Header names**

Reserved names are rejected. Examples include `host`, `cookie` and `user-agent`, along with names that begin with `content-`, `proxy-`, `x-forwarded-` or `anthropic-`. An underscore counts as a hyphen in this check, so `user_agent` is rejected just as `user-agent` is.